**Q: Now that cloud sessions are covered by our BAA, is anything a Claude Code session sends to GitHub or to an allowed domain covered as well?**

It isn't. Under the unified HIPAA configuration on Claude Enterprise, your Business Associate Agreement (BAA) with Anthropic covers cloud sessions once an Owner has them turned on. GitHub access and network access, however, can both open an outbound path from those sessions, and the BAA doesn't cover data that leaves through either of them. Review your own network policy before you decide to enable them. Leaving GitHub off doesn't fully close that path, because sessions can still use GitHub accounts that developers connected before the configuration was applied.